**Pausing a contractor's key between projects**

Marisol runs engineering for a small design agency. A freelance developer has finished one sprint and will return in six weeks, and Marisol wants the API key he used to stop working during the gap without retiring it for good.

The Claude API's Disable API Key endpoint, one of its beta organization endpoints, fits this need. It turns an organization's API key off until the key is enabled again, so the stop can be temporary. Marisol sends a POST request with the key's ID in the path:

```
POST /v1/organizations/api_keys/{api_key_id}/disable
```

The key's `status` becomes `inactive`, and requests that use it are refused. It stays that way until it is enabled again, which Marisol can leave until the freelancer's next sprint begins.